# Worked Example: Revising a Lesson Package with k12-lesson-plan-creation

Suppose a teacher has received a math lesson from Anthropic's `k12-lesson-plan-creation` skill: a lesson plan, a worksheet and an observation template. All three were made from `lesson.json`, the baseline file that records what each document carries. The teacher now asks for two things: change the word problem's setting from a bake sale to a book fair with new numbers, and add more workspace on the worksheet.

**The new setting and numbers.** The skill directs Claude to make targeted edits to `lesson.json` first. Content registered in `shared` is edited there, once, and every document that pulls it follows identically. That category covers a problem, a source, the exit ticket, vocabulary, look-fors and the context's numbers, so the problem and its numbers are changed in `shared`.

**The sweep.** Any change to context, numbers or a task calls for a consistency sweep. Claude is to re-read every document and update each sentence that still mentions the old context, names or numbers. A line in the lesson plan that still refers to the bake sale would be rewritten here. At the end, no document may reference the replaced content anywhere; the skill names stale prose as the most common consistency failure.

**The extra workspace.** This request is aimed at one document, so it stays in the worksheet. A request to add a column to the observation grid would likewise remain in that document alone.

**Carrying the edits through.** The last move depends on the output path. For Docs and canvas, Claude updates only the parts and pages whose content changed. For Word, it re-renders the documents.